**Email to a project sponsor: running our agents on Microsoft Foundry**

You asked what it takes to run self-hosted Claude Managed Agents with Microsoft Foundry answering the model calls, which means setting `inference.provider` to `foundry`.

Access comes first. We request it through our Anthropic account team. Anyone who belongs to a Claude Console organization that already has access can sign in at platform.claude.com and switch to that organization.

Foundry covers the tools we listed: `web_search` and `web_fetch`, after we turn on web tools, plus async tools.

Fast mode affects the budget. Foundry offers it as a separate model, priced above the standard one, and every request to that model runs fast. For Claude Opus 5.5 the work is three steps:

1. Deploy `claude-opus-5-5-fast` in Microsoft Foundry under that name.
2. Add its ID to the settings file and apply the change:

   ```yaml
   models:
     settings:
       claude-opus-5-5-fast: {}
   ```

3. Point each agent at `claude-opus-5-5-fast` and omit the `speed` field (`Speed` in C# and Go).

Engineers should not set `fast_supported` on the standard `claude-opus-5-5` model. On Foundry, that makes every turn fail for agents that request fast mode.

We give up two features that exist only with the `anthropic` provider, the Claude API. One is pinning the region where inference runs: with `foundry`, as with `bedrock`, `vertex` and `gateway`, the server refuses requests that set `inference_geo`. The other is server-side model fallback, where another Claude model can answer a request that a safety classifier declined. On Foundry such a request ends the turn with a refusal.